Tomás runs operations for a small hosting company and has two wishes. He wants monitoring alarms to reach Claude Code, and he wants to message Claude from a chat app and get answers back in the same chat.

These map to the two kinds of Claude Code channel, an MCP server that pushes outside events into a session (research preview; Team and Enterprise organizations must enable it). The alarms need only a one-way channel, which forwards alerts, webhooks or monitoring events for Claude to act on and expects no response.

The chat needs a two-way channel. A chat bridge of this kind forwards messages in and also exposes a reply tool, which Claude uses to send messages back out. The reply tool is what separates the two designs, so Tomás adds one to the chat bridge and leaves it off the alarm forwarder.